**The owner-reference loop without Secrets**

The owner-reference loop, step 6 of the self-hosted Claude Managed Agents move to Agent Sandbox `v1beta1` on GKE, patches `pvc,secrets,pods,services`. If an admission policy refuses the Secret edits, omit `secrets,` from the loop. Then, whenever a sandbox from before the move is deleted, delete the Secrets whose names start with `<sandbox-name>-nonce`, or its session can't get a new sandbox.

```bash
for object in $(kubectl -n cma get pvc,pods,services -o jsonpath='{range .items[?(@.metadata.ownerReferences[0].apiVersion=="agents.x-k8s.io/v1alpha1")]}{.kind}/{.metadata.name} {end}'); do
  kubectl -n cma patch "$object" --type=json -p '[{"op":"replace","path":"/metadata/ownerReferences/0/apiVersion","value":"agents.x-k8s.io/v1beta1"}]'
done
```